Sofia is starting a Salesforce app with a React front end. She has no project folder yet, and she will also need an org to create for testing and delete afterward.

Two skills in the Salesforce Development plugin for Claude Code cover these jobs. The `dx-project-create` skill scaffolds a new Salesforce DX project from any template: standard, empty, analytics, agent, or a React/Angular UI-bundle app. It sets the project up end-to-end, which includes relocating the session and connecting an org. Sofia's app fits the UI-bundle template.

The `dx-org-manage` skill handles org operations. It creates scratch orgs and can list, display, resume and delete them. It also creates org snapshots and opens orgs in the browser. Its description stresses that the skill executes these operations, so a request from Sofia to delete a scratch org is a request to carry out the deletion.